**Decision guide: which part of Warp's webinar answers your question?**

The on-demand claude.com webinar "How Warp builds self improving agents on Claude" covers several topics around agents that learn from human corrections. Match your team's question to the relevant part below.

**If one agent works well but serves a single use case,** look to the topic titled "From one-off to org-wide." It deals with taking that one use case and making it a repeatable automation pattern across teams. The webinar's broader aim here is to expand agents from one-off helpers into systems that compound across an organization.

**If people correct your agent and you want those corrections to count,** the relevant material is on feedback. The webinar explains how to capture human feedback signals and how to turn them into skill updates.

**If you need to know where the learning is held,** see "Self-improvement loops with skills." The loops shown there use skills as the substrate, or base layer, on which agents capture, review and learn from what people tell them.

**If you are unsure which feedback deserves a response,** go to "Frameworks you can steal." This part gives Warp's approach to evaluating feedback signals and to deciding what an agent should learn versus ignore, in the form of frameworks that other teams can take up.

**If you want to see an agent doing this,** the developer-focused walkthroughs cover Warp's PR review agent, which the webinar page says refines its own review criteria over time.